**Lecture notes: who holds an agent's secrets?**

Agents that call outside services need to authenticate to them. In Claude Managed Agents (beta, header `anthropic-beta: managed-agents-2026-04-01`), the feature for this is the vault. The developer stores credentials in a vault and Anthropic manages them from there. A session gains a vault when that vault's ID appears in the session's `vault_ids`.

*What goes in.* Each secret inside a vault is called a credential, and the kinds divide by purpose.

1. For authenticating to an MCP server through OAuth, the vault holds an OAuth credential. It is refreshed automatically.
2. For an MCP server that accepts a fixed token, the vault holds a static bearer token.
3. For secrets outside MCP, there is the `environment_variable` credential. Its value is substituted into outbound requests at egress, meaning the point where a request leaves.

Consider an agent that reads tickets from an OAuth-protected MCP server, queries a second MCP server with a fixed token, and calls a weather service's HTTP API with a key. Those three needs correspond, in order, to the three kinds above.

*How they are managed.* The API is close to symmetrical across its two levels. A vault can be created, listed, fetched, updated, deleted and archived, and a credential supports those same six operations. Credentials add a seventh, McpOauthValidate, whose job is to validate an MCP OAuth credential. Of the three kinds in the example, it concerns the ticket server's credential.

*Check your understanding.* Which field connects a vault to a session? `vault_ids`. Which MCP credential refreshes without the developer's involvement? The OAuth one.